**Glossary: terms used with the Claude code execution tool**

**Container.** The server-side sandbox in which the code execution tool runs Claude's commands. Data handled inside it, whether uploaded files, execution artifacts or outputs, is kept for up to 30 days.

**Tool version.** The `type` string in the tool definition. Three versions are current: `code_execution_20250825`, `code_execution_20260120` and the newest, `code_execution_20260521`. Moving among them means editing that string, and the same documented response blocks come back from all three.

```json
{"type": "code_execution_20260521", "name": "code_execution"}
```

**`bash_code_execution_result`.** The response type that reports the outcome of a Bash command under `code_execution_20250825` or later. It carries fields such as `stdout`, `stderr` and `return_code`.

**`text_editor_code_execution_*_result`.** The family of response types that report file operations under the current versions. The asterisk stands for the part of the name that differs from one type to another.

**Programmatic tool calling.** A capability through which code running inside the code execution container calls tools that the developer has defined. It arrived with `code_execution_20260120`. On Claude Haiku 4.5 it isn't available: that model accepts the newer version strings, but they behave like `code_execution_20250825` there.

**REPL state persistence.** The other addition in `code_execution_20260120`, also unavailable on Claude Haiku 4.5.

**Files API.** The companion API for file transfer. It carries files toward the tool, by uploading them for analysis, and away from it, by downloading the files that code execution produces.